List Slack Channels is the beta Claude API endpoint that returns the Slack channels set up for Claude Tag in one Slack workspace.

```
GET /v1/organizations/claude_tag/slack_channels
```

Results are ordered newest first by `created_at`. Channels that have not been set up do not appear, because the full list of a workspace's channels is held by Slack.